State framework codes appear throughout Claude's differentiated English language arts (ELA) output whenever Step 0 of the workflow has established the teacher's state, and the jurisdiction is also passed in the call to the Learning Commons Knowledge Graph, the connector that provides academic standards. With that connector available, Claude follows the ELA portion of `references/learning-commons-kg.md`. Without it, Claude relies on best knowledge, and the teacher plan must carry a disclaimer footer. These are the standards-grounding instructions of Anthropic's `k12-lesson-differentiation` skill.